Rendering a product demo video takes about seven minutes through the MCP tool that a marketing studio connected to its agent. Short clips come back fine, while the long ones are dropped at the four-minute mark. The developer raised the timeout for model calls, and nothing changed.

MCP tool calls have a timeout of their own on a self-hosted Claude Managed Agents server. `limits.mcp_call_timeout` sets how long one MCP tool call can run before the server gives it up, and the default is `4m`. Its environment variable is `CMA_LIMITS__MCP_CALL_TIMEOUT`. The setting the developer changed, `limits.model_call_timeout`, covers model calls.

A value such as `10m` leaves room for the seven-minute render. It belongs in the server's YAML settings: `compose.config.yaml` on Docker Compose, or the Helm chart's `server.config` value on Kubernetes. The servers must then be restarted.